**Is "Rate chats" a personal preference or an organization setting?**

*Question:* I just became an Owner on our Claude Team plan and noticed a toggle named "Rate chats." If I flip it, am I only changing my own account? I don't want to surprise my colleagues by accident.

*Answer:* Flipping it reaches beyond your own account. On Claude Team and Enterprise plans, "Rate chats" is changed for the organization, and it governs whether the organization's members can submit thumbs up / thumbs down feedback to Anthropic. Your colleagues are the people it affects, so let them know first if you want to avoid a surprise. A Primary Owner or Owner is the one who manages this toggle on the organization's behalf.